**The `type a message to continue` toast**

`type a message to continue` is a toast that a Claude Code user can see in an interactive session when certain mod calls are refused after the user interrupts a turn. The calls are `$.session.send` to a subagent that finished or to an agent team teammate, and `$.tool.call` of Bash with `run_in_background: true`, Monitor, or CronCreate. Such calls stay refused until the user's next input. This handling after an interruption requires Claude Code v2.1.304 or later.